Ines writes technical manuals most of the week, and she drafts playful copy for the company newsletter in a project of its own. Her manual-writing preferences keep creeping into the newsletter drafts, so she starts every task by typing "ignore my usual style notes."

She uses Claude Desktop on third-party (3P), where version 20.10192.0 or later shares memory by default between a project and the user's chats and tasks outside it. Memory here means the notes that Claude saves and reads later. A switch keeps one project's memory separate, and she can set it herself:

1. Open the project's page.
2. Click the **Memory** row.
3. Turn off **Use account memory**.

The switch applies to that one project. Her other projects keep the default sharing unless she turns the switch off in each of them.